Catching a distribution problem before a developer relies on the new route is the reason the process ends with every developer checking for the configuration inside Claude Code. Three steps come before that check. First the admin deploys the product by its own documentation and supplies the provider credential that authenticates forwarded requests. Next, each developer is issued a gateway credential, and then the base URL and a credential are distributed. This four-step sequence is how an organization rolls out an LLM gateway for Claude Code, and it doesn't vary by product.